Interview notes and survey data can be turned into structured insights with a plugin from the Claude marketplace on claude.com. The plugin is called Product Management, and its listing says it helps users "synthesize user research faster." A product manager who holds such notes or data and wants structured insights from them uses its `/synthesize-research` command.